Reviewing a colleague's pull request for a phone feature, Ingrid wants a short list of safety points to check before she approves it. The Zoom plugin's Zoom Phone preflight runbook supplies three security controls.

The first concerns Smart Embed, the Zoom Phone surface loaded through an iframe or script: its `postMessage` handling must enforce a trusted origin. The second concerns webhooks: signatures must be validated with the secret token. The third concerns credentials: OAuth secrets must be server-side only.

Ingrid reads the code with those three in mind. She looks for an origin check wherever `postMessage` messages are handled, for signature validation at the webhook endpoint, and for any OAuth secret that appears in code shipped to the browser. A missing origin check, a skipped signature validation or a client-side secret would each fail this step of the runbook.